While designing the client table for a cleaning-crew dispatch assistant, a developer has three Anthropic identifiers on a sticky note and can't remember which one travels with each chat request.

Onboarding an end customer to Enterprise Frontier Safeguards (EFS), a beta feature on Claude Models on Google Cloud (Google managed), connects them this way:

- The eligibility list's ID starts with `elst_`. It comes from Anthropic's list, which the platform matches the customer against, and it is an input to the profile creation call as `eligibility_list_id`.
- The default workspace's ID is the other input, passed as `workspace_id`.
- The user profile ID starts with `uprof_` and is what the creation call returns.

The `uprof_` value is the one to store per client. It accompanies every request made for that client, in the `anthropic-user-profile-id` header.